**I've learned the hard way how picky Claude Code's marketplace allowlist is about exact URLs. Do I have to enumerate every spelling in `blockedMarketplaces` too?**

No, the blocklist matches more widely than `strictKnownMarketplaces` does. For a single `github.com` repository, the `git@` and `https://` forms, `.git` suffixes, and trailing slashes all hit the same entry. A `github` entry also blocks the equivalent `git` URL, and a `git` entry blocks the equivalent `github` source.

Two more rules widen it. In an `owner/*` entry, the owner is compared without regard to case. An entry that omits `ref` or `path` blocks every ref and path of the repositories it matches.